**Q: My Skill folder got accepted into an Anthropic directory a while ago and I've moved on to other projects. Am I done with it?**

Acceptance doesn't end your obligations. Once Anthropic includes your Skill folder, or any other submitted software, in one or more of its directories, the Anthropic Software Directory Terms require you to continue implementing and maintaining quality and security standards for it. Those standards must be consistent with Anthropic's Software Directory Policy, a separate document that may be updated from time to time, so the policy as updated is the one you need to meet. If you fail to maintain the standards, your Skill folder may be removed from some or all of the Anthropic directories where it appears.